**Worked example: fixing a layout bug with Claude Code on a Mac**

Priya has a screenshot of a misaligned dialog on her clipboard and a local Claude Code session open in her terminal.

1. She presses Cmd+V and no image appears. On a Mac, that shortcut pastes text into Claude Code. She presses Ctrl+V, the shortcut for an image from the clipboard, and the screenshot goes in.

2. The fix will touch several files, so she uses Shift+Tab to reach the `acceptEdits` permission mode. Claude's file edits now go through without prompting her. When Claude wants to run the test command, it stops and asks, because this mode still requires approval for shell commands, network calls and anything outside the working directory. Had she wanted tighter control, she would have stayed in default mode.

3. Her second prompt leads to edits she dislikes. Because a checkpoint is recorded automatically at every prompt, she runs `/rewind` and rolls back to an earlier one. Nothing was committed yet. For committed work, the tool would have been a normal `git revert`.

4. A teammate, Sam, asks to see how she reached the fix. He cannot open her session himself, since local sessions sit on her machine, stored per project directory. She runs `/export`, which writes the conversation to a file, and sends it to him.

Local storage keeps teammates out unless she shares, but her company may be able to review her sessions. A cloud session set to Team visibility, or one started from Slack, can be visible to other members of her organization.